**Q: I remember reading that Anthropic's Claude-based alert triage was something like five to ten times faster than doing it by hand. Did I get that right?**

Yes. Anthropic reported 5-10x time savings compared to manual triage for CLUE (Claude Looks Up Evidence), its Claude-powered detection and response platform. The figure was based on 30 days of usage, during which CLUE automated roughly 12,000 queries and 27,000 tool calls. Triage here means the first pass over security alerts, in which each alert is enriched with context and assigned a disposition such as false positive or true positive. Anthropic attached a note to the number: the results were generated using Claude Sonnet and Opus models. The 5-10x range is Anthropic's own reported result from its Detection Platform Engineering team's use of the platform.